The Horizon3 NodeZero plugin for Claude supports three kinds of work. First, users can launch NodeZero autonomous pentests (penetration tests). Second, they can search through the results of previous pentests and analyze them. Third, they can verify remediations, meaning the fixes applied to problems. The plugin is listed in the Claude marketplace.